# Textbook Passage: Narrowing What an MCP Tunnel Can Reach

MCP tunnels on Claude Platform are in research preview, and trying them requires an access request at claude.com/form/mcp-tunnels. The architecture arrives with outbound-only connectivity, end-to-end encryption and IP validation. Those defaults are strong, yet the security of a running tunnel stack also rests on the operator's configuration and daily operation. Much of that work consists of narrowing access, at the network level and at the server level.

## Narrowing the network

The proxy reads a setting called `upstream.allowed_ips`. It is the proxy's primary defense against SSRF (server-side request forgery), and it should contain the smallest CIDR ranges that cover the upstream MCP servers, the servers placed behind the tunnel. A range that spans a whole network when the servers occupy a small part of it is broader than recommended.

A second control sits outside the proxy's configuration. Both the proxy and cloudflared should be able to reach only the destinations named in the tunnel network requirements. Kubernetes deployments enforce this with NetworkPolicy, and Compose deployments enforce it with host firewall rules.

## Narrowing the servers

Every upstream MCP server should require OAuth as the MCP authorization spec describes it. The tunnel already authenticates its transport, and OAuth adds defense in depth above that. It also makes user-level authorization possible at the data layer.

Scope matters as well. A server built to look up order status, for example, should expose the tools and data needed for order lookups and nothing more.

| Control | Applied to |
|---|---|
| `upstream.allowed_ips` | Proxy |
| NetworkPolicy or host firewall rules | Proxy and cloudflared |
| OAuth requirement | Each upstream MCP server |
| Minimal tools and data | Each upstream MCP server |